Independent authors use a small web service to generate promo pages for their novels, and a thriller shouldn't look like a cozy mystery. The service's developer once counted on the `temperature` setting to make designs differ. On Claude Opus 4.8 the pages keep arriving in the model's default cream-and-serif style.

For anyone who relied on `temperature` for design variety, the approach to use with Claude Opus 4.8 is to have the model propose options before it builds:

```text
Before building, propose 4 distinct visual directions tailored to this brief (each as: bg hex / accent hex / typeface — one-line rationale). Ask the user to pick one, then implement only that direction.
```

This step breaks the default style and produces meaningfully different directions from one run to the next. It also gives users control: the author sees four short proposals and chooses the one that gets implemented.